**Q: I assumed every `ant auth login` is confined to one workspace, and that `--admin` just swaps my scopes for an admin one. Right?**

Both assumptions need correcting. A usual `ant` CLI sign-in does work in a single workspace. An admin sign-in reaches further: with the `org:admin` scope, it can make changes across your whole Claude Console organization.

The `--admin` flag is also additive. It doesn't replace anything. It takes the scopes that a sign-in already requests and adds `org:admin` to them:

```bash
ant auth login --profile admin --admin
```

In this command, `--profile admin` signs you in under a separate profile named `admin`, and `--admin` is the part that requests the extra scope. You need the admin role and the latest `ant` CLI for it.